**How should I size max_tokens for schema-constrained responses on Claude Opus 5.6, and which errors deserve a retry?**

Set `max_tokens` to about twice the output you expect, counting thinking as part of that output. The margin is needed because, with structured outputs or strict tool use, a Claude Opus 5.6 response can consume more output tokens than it hands back to you. Sizing the limit from the visible JSON alone can leave too little room. The field is `maxTokens` in the Java and PHP SDKs and `MaxTokens` in the C# and Go SDKs.

Add retry logic for 429 and 529 errors as well. The API can return either status when it compiles a JSON output schema.